**Q: Public trading multiples only tell me so much. Which Claude feature should I use to find what companies actually sold for recently?**

Use Research, the Claude feature that finds current transaction data across multiple sources. A run takes a few minutes, and the result is a thorough report with verified citations. If your financial data connectors are enabled, Claude can also cross-reference your internal knowledge with external market data. Claude Academy's sample request reads:

```
Find healthcare SaaS exit transactions in the last 18 months for companies in the $50-100M ARR range. What multiples did they actually achieve? How does our 7.0x exit assumption compare to recent deals, not just public trading multiples?
```